**Design choices at Spellbook, and the reasons behind them**

Spellbook builds Claude-powered contract agents for lawyers. Anthropic's case study of the company records several decisions that a team building on foundation models also faces, along with what Spellbook chose.

**Fine-tune a model, or engineer around one?** Spellbook tried fine-tuning early and abandoned it, betting instead on the engineering around foundation models. "Most of the value we add is in the harness that goes around the models," said CEO Scott Stevenson.

**Where should the agent work?** Lawyers use a Microsoft Word add-in, in which agents spot issues, negotiate terms, and revise agreements in the document itself. This lets lawyers keep their file format, formatting, and habits. Stevenson calls it "kind of like Claude Code, but for contracts." A drafting tool retrieves the team's earlier language, and chat answers come with citations a lawyer can check.

**Where does the engineering effort go?** Much of the harness work goes to handling Word, whose formatting specification runs over 5,000 pages of comments, section numbering, and tables. Stevenson gave the reason: "If you mess up a lawyer's document formatting at all, they just won't use the product."

**How far should an agent reach?** Spellbook keeps the reach deliberately narrow. Edits are confined to specified paragraphs so that a customer's contract can't leak, and zero data retention applies across the product.

**How is quality judged in use?** For each suggestion that Spellbook provides, it measures how many users actually accept. Stevenson said the company thinks this is better than an eval, because it measures users' subjective preferences and whether Spellbook is meeting them.